**Add marketplace**, on Cowork's **Plugins** page, registers a Git repository as a place to install plugins from. Select it and enter the repository's URL. Cowork accepts the standard form and, for GitHub, a shorthand:

```
https://github.com/owner/repo
owner/repo
```

Plugins defined in the repository then appear alongside those from other marketplaces, and you install them the same way.